Priya, a freelance translator, uses Claude in long bursts before deadlines. One afternoon it told her to wait a few hours; another time it told her to wait until a particular day. She couldn't tell whether these were the same restriction.

They are separate usage limits. A Claude plan has a weekly limit, and it also has a five-hour session limit, with one exception: verified Ultra accounts have no five-hour session limit. Some plans carry a further weekly limit that applies specifically to Fable.

For Priya, whose account is not a verified Ultra account, the short wait came from the five-hour session limit and the longer one from a weekly limit. If her plan includes the Fable-specific limit, she has two weekly limits to keep in mind: the general one and the additional one for Fable.